**Q: Hi! I've been running Terraform against Anthropic on my laptop, sometimes signed in and sometimes with a Developer API key. How do I work out which workspace each run touches?**

It depends on which credential the Anthropic Terraform provider ends up using.

With a login, the provider acts in the workspace you picked when you signed in. If you picked none, it uses the organization's default workspace. This holds unless the login's only OAuth scope is `org:admin`, in which case it acts in no workspace.

With a workspace-scoped Developer API key, the provider acts in the workspace that the key is scoped to.

To catch a mix-up between the two on the Claude API, set the optional `workspace_id` in the provider block. A credential acting elsewhere then triggers an error.